# Skills Over MCP working group

Skills Over MCP is a working group of the Model Context Protocol (MCP). It focuses on how agent skills are discovered, distributed, and consumed through MCP. The group's three leads are Ola Hungerford (GitHub `olaservo`), Peter Alexander (`poita`), and Sambhav Kothari (`sambhav`), and its Discord channel is `#skills-over-mcp-wg`.